Priya, a backend developer, came back from lunch to a quiet terminal and couldn't tell whether Claude was still looking after her pull request or had given up. She had typed `/ship` in Claude Code that morning. The ongoing work that follows `/ship`'s review, or that `/steward` starts, is called a watch: Claude keeps checking the pull request and works on failing checks and comments.

To find out, she types `/tasks` at the Claude Code prompt in her terminal. Once the review is done and while Claude is idle, a running watch appears in that list as a scheduled task whose name starts with `/steward --tend`. If the watch has already ended, she looks in the session for a line that starts `Stopped watching`.